**Commands to open up a .docx and put it back together in the docx skill?**

The docx skill, an example in Anthropic's November 2025 article on creating Skills, uses two scripts. A .docx file is essentially a ZIP archive of XML files and other resources, so the first script unpacks it into a directory and the second turns a directory back into a .docx:

```bash
python ooxml/scripts/unpack.py <office_file> <output_directory>
python ooxml/scripts/pack.py <input_directory> <office_file>
```

The argument order flips: `unpack.py` takes the file first, while `pack.py` takes the directory first. In the skill's own packing example, a directory called `unpacked` becomes `reviewed-document.docx`:

```bash
python ooxml/scripts/pack.py unpacked reviewed-document.docx
```